With a demo due the next morning, a startup founder named Rashid sent another request to Claude Code and was blocked by his claude.ai usage limit. He needed to know quickly what his choices were.

The Claude Code command `/rate-limit-options` shows the ways to keep working when a claude.ai usage limit blocks a request:

```
/rate-limit-options
```

The menu offers three directions. Rashid can wait and have the session continue automatically when the limit resets, he can add usage credits, or he can upgrade his plan.

The command requires a claude.ai subscription. The rows for waiting and continuing automatically require Claude Code v2.1.234 or later, so if Rashid wants to leave the session waiting for the reset, his installation has to be at least that version.